**Q: I was told the boutique example for the content-strategy skill in Anthropic's Small Business plugin runs purely on accounting numbers, with nothing from the owner. Is that right?**

No, the owner supplies two of the three inputs. The retail boutique example draws on sales data from QuickBooks, covering 18 months in the sample. It also takes the metric that the owner cares about, which is revenue in the sample, and the owner's own description of the shop's peak and slow seasons. The sample owner of the vintage clothing boutique puts it this way: "We peak April–May and November–December. Dead in July–August." Those seasons reappear in the resulting content brief, which plans around the July–August slowdown and the November–December peak.